The supplier-quote-request skill of the Claude for Manufacturing plugin lists six things for a bid recommendation to weigh: price at each quantity break, first-order total (extended price plus one-time tooling), lead time against the buyer's first article date, clause exceptions, approval status and single-source exposure. A supplier marked `not_confirmed_approved` may be recommended only if its requalification is named as a condition. When the comparison is missing a supplier, that gap is stated beside the recommendation.